# Worked example: uploading generated text and handling a failure

A Java program has produced a short piece of text in memory and needs to upload it as a file with the Anthropic Java SDK. No temporary file is required. The bytes go into a `ByteArrayInputStream`, which becomes the value of a `MultipartField`, the class through which the SDK accepts files.

```java
FileUploadParams params = FileUploadParams.builder()
    .file(
        MultipartField.<InputStream>builder()
            .value(new ByteArrayInputStream("content".getBytes()))
            .filename("document.txt")
            .contentType("text/plain")
            .build()
    )
    .build();

try {
    FileMetadata fileMetadata = client.files().upload(params);
} catch (AnthropicServiceException e) {
    IO.println(e.headers().values("retry-after"));
}
```

Here `client` is an `AnthropicClient`. `MultipartField` is imported from `com.anthropic.core`, while `FileUploadParams` and `FileMetadata` come from `com.anthropic.models.files`. Before JDK 25 style, `IO.println` is written as `System.out.println`.

The `catch` clause covers the case where the API answers with an error, because all exceptions for error responses descend from `AnthropicServiceException`. Its `headers()` method exposes the response headers, and `values("retry-after")` returns whatever that header holds, as a list.

Suppose the requirements change and the content is a PDF hosted at a URL. The field is then built from the URL's stream, and the rest of the program is untouched:

```java
MultipartField.<InputStream>builder()
    .value(URI.create("https://example.com/path/to/file").toURL().openStream())
    .filename("document.pdf")
    .contentType("application/pdf")
    .build()
```